Searching a community wiki bot's repository for strings affected by the `anthropic` Python SDK upgrade from 0.x to 1.x returns hundreds of lines. Some sit in link-handling code, some in a copied third-party folder, some in the README. The contributor wonders whether to fix them all.

Each hit gets classified before anything is edited:

- **SDK call site:** edit it.
- **Test:** edit it, and keep the test meaningful.
- **Docs, README snippet or notebook inside the scope of the upgrade:** edit it.
- **Unrelated use of the same name:** leave it. Examples are `urllib.parse`, a pydantic `.parse_obj`, `httpx` calls to other services, or a `temperature` variable that never feeds an SDK call.

Installed packages and vendored third-party code are never modified, and they are best excluded from the search at the start, along with `.git` and build output.